**Handing retrieved text to Claude along with the question**

After a search has found the document chunk that best matches a user's question, Claude needs to receive both in a single prompt. An application can write an instruction first and then set each piece inside its own tags:

```
Answer the user's question about the financial document.

<user_question>
How many bugs did engineers fix this year?
</user_question>

<report>
## Section 2: Software Engineering
This division dedicated significant effort to studying various infection vectors in our distributed systems
</report>
```

Here `<report>` holds the retrieved chunk and `<user_question>` holds what was asked. This assembly, building the final prompt, completes a retrieval-augmented generation (RAG) pipeline.